# Symptom guide: permission problems in the Anthropic Terraform provider

Permission failures on the Claude API don't all look like refusals. Match what you see to an entry below.

### The API says "not found" for a service account that you know exists

Service accounts, workspace service accounts, and federation resources come back as "not found" when a federation profile or login lacks `org:admin`. The answer is identical when a login has `org:admin` but its owner has stopped being an organization admin. With an API key, you get a clear refusal instead.

### `plan`, `apply`, and `destroy` all stop

When Terraform already manages those resources, it can't tell whether they still exist, and each command ends with an error such as:

```text
Cannot tell whether the resource exists
```

The resources stay in state. Give the provider block that manages them a credential with `org:admin`, check that the credential's user or service account has the admin organization role, and rerun the command.

### OpenTelemetry exports stopped after a credential rotation

Check whether the apply used a personal or service account key scoped to the organization. If the API refused that key while the apply was replacing a destination's credentials, the destination kept its old ones, and exports ended when the observability platform revoked them. Changes to OpenTelemetry destinations, workspace members, and external keys need a credential with `org:admin` in the provider block.

### Memory stores work, but skills can't be read

This pattern points to the login's role. For Claude Managed Agents, a login needs no developer role for memory stores and memories, while skills require at least a developer role even for reading. Switching to a personal key scoped to a workspace doesn't remove the constraint, because your role limits that key too, including on skills and on reading environments.